**Q: So sometimes none of Claude's suggested choices fit, and I'd like to give people a box to type their own answer. I'm on the Claude Agent SDK. Am I stuck returning one of the provided labels?**

You aren't. When Claude asks through the `AskUserQuestion` tool, your app replies with an `answers` object keyed by question text, and the value is normally the chosen option's `label`. If your application supports free-text input, put the user's custom text in as the value instead. Suppose Claude asks about output format and the user types "A bulleted list":

```json
{ "How should I format the output?": "A bulleted list" }
```

The key stays the exact `question` text.